# Decision Guide: Researching and Citing Standards in marketing-claims-review

The marketing-claims-review skill, in the product-legal plugin of Anthropic's claude-for-legal repository, tells Claude to research the advertising and substantiation standards currently operative for the relevant jurisdictions and media before clearing any copy. Its examples are the Federal Trade Commission (FTC), the National Advertising Division (NAD), state UDAP (unfair or deceptive acts or practices) regimes, sector regulators for healthcare, financial and children's products, and platform-specific policies. Three questions govern what happens next.

**Did the configured legal research tool return enough?** If it returned few or no results for a standard, the "no silent supplement" rule applies. Claude is to report what was found and stop, and must not fill the gap from web search or model knowledge without asking. It offers four options:

1. Broaden the search query.
2. Try a different research tool.
3. Search the web, with results tagged `[web search — verify]`, to be checked against the issuing authority before anyone relies on them.
4. Flag the point as unverified and stop.

Accepting lower-confidence sources is a lawyer's decision.

**Can the current standard be verified?** If so, Claude is to cite primary sources with pinpoint references. If not, it is to flag the point for attorney verification and avoid stating a rule it has not confirmed.

**Does the standard map to a specific quoted claim?** If it does not, it is dropped, because a blanket list of FTC guidelines, NAD practice notes or sector rules makes the load-bearing ones invisible.

| Standard | Cited only when |
|---|---|
| Endorsement Guides (16 CFR Part 255) | The copy has an endorsement, testimonial or influencer content |
| Disclosure-overlay rules | A claim in the asset triggers the overlay |
| A sector regulator | The copy targets or implicates that sector |